### `CLAUDE_CODE_AWS_CHAIN_RESOLVE_TIMEOUT_MS` and Bedrock wizard timeouts

`CLAUDE_CODE_AWS_CHAIN_RESOLVE_TIMEOUT_MS` raises the limit, expressed in milliseconds, that Claude Code's Bedrock setup wizard applies when waiting for AWS during credential verification. The default is 60 seconds. Raise it only when a credential helper in your AWS profile legitimately takes more than 60 seconds to prompt you. Wizard timeouts have two common causes: a network or proxy that stalls requests to AWS, the SSO token refresh included, and a credential helper that is still waiting for input you can't see. A stalled network or proxy is not a reason to increase the variable.